**Looking at Anthropic's example ticket router, I count five intents: support, feedback, complaint, order tracking, refund/exchange. And tickets can get several, right?**

Both counts are off. The example prompt defines three valid intents, because `Support, Feedback, Complaint` is a single label. It lists them explicitly inside `<intents>` tags:

```
<intents>
<intent>Support, Feedback, Complaint</intent>
<intent>Order Tracking</intent>
<intent>Refund/Exchange</intent>
</intents>
```

Multiple labels aren't allowed either. Directly after the list, the prompt tells Claude:

```
A request may have ONLY ONE applicable intent. Only include the intent that is most applicable to the request.
```

A message that grumbles about slow shipping while asking for money back touches more than one category, but this prompt asks Claude to return just the most applicable intent.